Real usage testing is its own item in the checklist Anthropic provides for Agent Skills, the packaged instructions and scripts that Claude loads from `SKILL.md` when needed. It sits beside the requirement for at least three evaluations and is not replaced by it: before sharing, the Skill should also be tried in real usage scenarios. A companion item covers team feedback, which should be incorporated into the Skill. That feedback item is conditional and counts only where it is applicable.